`migrate.database.url`, a setting in the Kubernetes server values file of self-hosted Claude Managed Agents, gives the database migration a connection of its own. Its Docker Compose counterpart is `store.migrate_database_url`. You need one of them when you upgrade from 0.17.0 or earlier and the migration would otherwise connect through a pooler in transaction mode, because the migration or the server fails in that case. Set the value to a direct connection to the database.